**Q: I truly don't know where our claims are kept, and I suspect IT won't hand over direct access anyway. What happens then with the anthropics/healthcare fraud-detection skill?**

A: The skill's LOAD-CLAIMS guide covers both problems. If you don't know the location, Claude asks, "What do your analysts open when they need to look at a claim?", since that tool's connection is a way in. Failing that, it asks who on your data/IT side owns the claims warehouse and whether they can be looped in. If direct access is refused, Claude requests a one-time extract: about 6 months of professional and institutional claims with member IDs, as CSV or Parquet at a path it can read. That extract is enough to build the mapping, and production access can follow.